The submit button was clicked, a message appeared, and a developer at a commercial real estate firm told the vendor of its lease-drafting assistant that the paperwork was with Anthropic. The message, on a second reading, said the organization wasn't eligible yet. He wonders whether to mark a date for the verdict.

There is no verdict to wait for. In the Verification Portal, Anthropic's site for applying to programs, an application for Enterprise Frontier Safeguards (EFS, in beta) that was submitted from a vendor's link shows **In review** on its page. A message about not being eligible yet, shown in place of that status, means the portal never sent the application, so no decision follows. Checking the page right after submitting settles the matter: **In review** marks an application that reached Anthropic, whose review can take several weeks.